A ski resort's app team wrote instructions that help Claude turn grooming logs into morning trail reports. They checked the result twice, both times on Opus, and now ask whether that counts as tested.

It falls short on two counts. The instructions form an Agent Skill, which is a `SKILL.md` file with supporting files that Claude reads when they become relevant. Anthropic's checklist for sharing a Skill asks for at least three evaluations, and it asks for testing with Haiku, Sonnet and Opus. One model alone does not satisfy it.

For the trail reports, the team might build evaluations around a normal day, a day with closed lifts and a log with missing entries. Three is the floor, so they can add more. They then test the Skill on Haiku and on Sonnet as well as Opus. The same checklist also calls for testing with real usage scenarios.